In "Building effective human-agent teams," published June 24, 2026, Anthropic said it had spent the last several months testing the technology required to make teams of humans and AI agents successful. Its conclusion was that technical capabilities form the foundation for an agent to participate productively across a team of many humans, but that success takes more: teams also need specific ways of working and shared norms.